A chief operating officer is writing a short note to the partners on what the firm should expect from giving Claude to its compliance and legal staff. She wants to state the result in terms of how people's work changes.

Anthropic's guide "The AI investment firm" names three outcomes. Compliance officers can focus on deciding cases instead of assembling them; in the guide's alert workflow, Claude reads flagged items and drafts recommendations for the officer. Counsel can spend more of their time on negotiation, with Claude checking agreements against the firm's playbook and drafting redlines. And the firm has a record of its AI use, because prompts and responses are captured in its compliance archive. These outcomes are Anthropic's claims in the guide.